# Escalation note: MCP tunnel problems to take to the Anthropic account team

Some MCP tunnel problems in Claude Enterprise can't be fixed from a cluster or a host. This note lists what to check locally and when to escalate. "Owner" means an Owner or Primary Owner in claude.ai, and "setup" means the tunnel's setup component.

**No Tunnels page.** When **Organization settings** has no **Tunnels** page, or the link opens a different settings page, confirm two things first: you're an Owner in an Enterprise plan organization, and no compliance configuration rules out tunnels. If both are true, request access to MCP tunnels from the account team. A page that permits only archiving and revoking is the expected state after an organization loses the use of tunnels.

**Token creation is off.** "Creating tunnel tokens is turned off for this organization" comes from the setting that allows new API keys, which connect tokens and setup tokens both follow. Ask the account team how to allow new keys. Tokens already issued work until they expire, so raise the request before a connect token expires.

**Too many tunnels.** "Limit of 10 tunnels reached" and "This organization already has the maximum number of tunnels it may create" have the same two remedies. Either remove an unused tunnel together with the person who runs its tunnel stack, or ask the account team about the limit. Removal archives the tunnel permanently.

**Setup statuses.**

| Setup reports | Action |
| --- | --- |
| 400 for your organization's configuration | Contact the account team. |
| 403 with `Tunnel management API is not enabled` | Contact the account team. |
| 400 for a disabled or revoked customer-managed encryption key | Have the key turned on again, then rerun setup. |
| 400 for an archived tunnel | Set up a new tunnel. |
| 503 | Rerun setup later with the same token. |